**My project info is scattered: meeting notes in a text file, a tracker in a CSV. If Claude merges them, can I still work on the result in Excel?**

Yes. Claude's file creation feature can consolidate inputs of different file types, including exactly that pair, into a native multi-sheet Excel workbook with live formulas and formatting. Open the output directly in Excel and everything remains fully editable.

When you change a value, the calculations that depend on it update. When you add new data, it automatically inherits the workbook's formatting rules. You can also expand the analysis with your own additions, so the workbook can keep serving as your tracker after Claude hands it back.